**Q: I've made leveled worksheets by hand for years, and my plan always ends up saying something slightly different from the handouts. How does the k12-lesson-differentiation skill keep that from happening?**

Anthropic's k12-lesson-differentiation skill settles the content in one file, `differentiation.json`, before producing any document. That file fixes what the set contains: every task, scaffold, answer space, vocabulary item and teacher note, along with the exact wording of anything that appears in more than one document. Because the teacher plan and the three tier documents all come from it, they cannot disagree. The skill's rule R6, which requires the same context and the same core tasks across tiers, then holds by construction, whichever way the documents are made.